A project coordinator at a national parks service has been asked to organize the arrival of an AI tool across several teams. He does not know whose approval each step needs, who will carry it out, or what order to follow.

Both questions appeared on the agenda of Anthropic's webinar "Best Practices for Government: Expanding Claude Across Your Department", scheduled for January 20, 2027. One item covered whom to bring in. For each area of a Claude rollout it separated two roles: who can say yes and who does the work. Another item covered how to get started, with a simple roadmap and a template worksheet that attendees fill in for their own department. For the coordinator, the first item concerns approvers and doers, area by area, and the worksheet is the piece meant to be completed with the details of his own organization.